`{ agent_toolset_20260401 = {} }` shows how the Anthropic Terraform provider (beta) writes one entry in an agent's `tools`: the tool type serves as the key. The same shape appears on Claude Managed Agents on Amazon Bedrock (`platform = "bedrock"`), where an agent is able to use a memory store once this entry is added to its `tools`:

```hcl
{ memory_toolset_20261030 = {} }
```